**Q: I run Claude Code on Windows and was about to enable WebDAV for some shared folders. Any conflict?**

Anthropic recommends against it. When Claude Code runs on Windows, avoid enabling WebDAV, and avoid letting Claude Code access paths such as `\\*` that may contain WebDAV subdirectories. The risk is that enabling WebDAV may allow Claude Code to trigger network requests to remote hosts, bypassing the permission system, which is the mechanism that would otherwise govern what Claude can do without asking you. Microsoft has also deprecated WebDAV because of security risks, so it's a feature to leave off on a Windows machine where you use Claude Code.